Concentriq LS is a plugin listed in the Claude marketplace on claude.com. It connects Claude to Concentriq LS, and its listing summarizes the plugin in one line: "Search, annotate, and get insights on your pathology images." The entry appears at claude.com/marketplace/plugins/concentriq-ls, where it carries an "Add to Claude" link and names the tools that the plugin provides, among them `list_images`, `create_annotations` and `get_ias_analysis`.